Server-side fallback supports ten models on the Messages API, where it is in beta on the Claude API and Claude Models on Google Cloud (Anthropic managed). The feature reruns a refused request on another model. The supported models are Claude Fable 5.2, Claude Mythos 5.2, Claude Fable 5.1, Claude Mythos 5.1, Claude Fable 5, Claude Opus 5.6, Claude Opus 5.5, Claude Opus 5, Claude Sonnet 5.6 and Claude Sonnet 5.5.